**I assumed a 404 from `/v1/organizations/connector_requests` meant that nobody had requested anything yet. Wrong reading?**

Check for a missing beta header before concluding anything about the data. Connectors API endpoints under `/v1/organizations` return 404 Not Found when a request lacks `anthropic-beta: ce-connectors-2026-09-16`, and every request needs it:

```http
GET /v1/organizations/connector_requests
anthropic-beta: ce-connectors-2026-09-16
```

Confirm eligibility too. The Connectors API, which is part of the Admin API, is in beta for Claude Enterprise organizations, and organizations with HIPAA readiness enabled can't use it. If you authenticate with a Compliance Access Key, it needs `read:compliance_org_data`, and the Compliance API must be on.